T-Mobile keeps human expertise central as AI becomes more deeply integrated into its engineering processes, according to Anthropic's December 17, 2026 article. Its engineers review and validate AI-generated code, assess proposed fixes and decide what moves into production. The company also completed security and governance reviews before it expanded Claude's use across its software engineering teams.